**If the vault or environment behind a scheduled agent goes away, does the job just keep failing every night until someone notices?**

No, it stops itself. For Claude Managed Agents scheduled deployments (beta, header `managed-agents-2026-04-01`), an unrecoverable session-creation error such as `environment_archived_error`, `vault_archived_error` or `vault_not_found_error` makes the trigger record a failed run and pause the deployment. The deployment's `paused_reason.error.type` mirrors the run's `error.type`, so either one tells you the cause.

To recover, fix the referenced resource or update the deployment to use another one, then unpause it. With the Python SDK:

```python
client.beta.deployments.unpause(deployment.id)
```

It resumes at the next scheduled occurrence, and the triggers missed while paused are not backfilled.